**New to Claude Managed Agents. How do I turn on versioning for an agent? I can't find a flag.**

There is nothing to turn on. With the Python SDK, `client.beta.agents.create` returns an agent at `version: 1` without you asking for it:

```python
from anthropic import Anthropic

client = Anthropic()
agent = client.beta.agents.create(
    name="ticket-triage",
    model="claude-sonnet-5-5",
    system="You are a support-ticket triage agent for a usage-billed API product.",
)
print(agent.id, agent.version)  # version is 1
```

Each later call to `agents.update` produces a new version under the same agent `id`. Versions are immutable, so an update adds a version rather than rewriting an earlier one. The version number is the handle you use to pin sessions to a specific prompt and to roll back to an older one.